Newest first is how the Anthropic Terraform provider lists webhook endpoints unless told otherwise, because the sort on `created_at` defaults to `desc`. To reverse that and get ascending creation time, choose "asc", the only other accepted value. The setting is the optional `order` argument of the `anthropic_beta_organization_webhooks` data source, written in its block as:

```hcl
order = "asc"
```